Request models in the Anthropic C# SDK are immutable, and the contributor guide (CLAUDE.md) says to build them once and use `with` for conditional additions. It warns about this pattern:

```csharp
Prop = cond ? value : null
```

On most optional properties the line is harmless, because a `null` assignment is ignored. On properties that the OpenAPI spec marks nullable, such as `ContextManagement`, `CacheControl` and `Container`, the assigned `null` goes out as `"prop": null`. The API may treat that differently from an omitted property.